**Q: Experienced CI engineer here. I expect morning-plant-pulse shows OEE with availability, performance and quality split out rather than one blended score. Correct? And how is output broken down?**

Correct. On the Today panel of the Operations Command Center, built by the morning-plant-pulse skill in Claude for Manufacturing, OEE (overall equipment effectiveness) is reported per asset or line with its three components in separate columns. A line stating the quality convention appears under the table.

Output against plan comes just before OEE on the panel. It is broken down by line, cell and product, with variances shown. Rows that are provisional are marked as such, and the proposed normalizations are listed.